**`CLAUDE_CODE_DISABLE_SHELL_HEAD_START` in Claude Code**

`CLAUDE_CODE_DISABLE_SHELL_HEAD_START`, set to `1`, turns off Claude Code's shell head start. The head start can run your shell startup files while Claude is still writing the first Bash command of the session, which is before that command's permission prompt appears. On Windows the variable has a second effect: PowerShell's early start is turned off too. It requires Claude Code v2.1.327 or later.

```bash
export CLAUDE_CODE_DISABLE_SHELL_HEAD_START=1
claude
```